The Feature Factory, a self-learning development system built with Claude Code, shortened two Twilio builds, as reported by its creator, Twilio's Michael Carpenter. A self-service IVR (interactive voice response system) that used to take multiple iterations took 5 minutes and one pass. A full AI voice agent that takes pizza orders, including recording, transcription and SMS confirmation, took 10 minutes.